A spreadsheet copilot swaps its tool list whenever the user changes tabs. Redesigning that will take weeks, and meanwhile Claude Fable 5.2 requests on the Messages API are being rejected. The cause is preserved thinking: changing the tools, the system prompt or an earlier message invalidates the thinking blocks that follow the change.

The developer can tell the Messages API to discard those blocks instead of refusing the request. The setting is `thinking.block_binding.prefix_mismatch_behavior`, and the value is `"drop_block"`. The relevant fragment of the request body is:

```json
{
  "thinking": {
    "block_binding": {
      "prefix_mismatch_behavior": "drop_block"
    }
  }
}
```

This control is in beta and needs the `thinking-binding-controls-2026-08-01` header. With it set, the Messages API does what the Message Batches API already does by default. Dropped thinking can lead Claude Fable 5.2 to use more output tokens, so the developer should measure those on real copilot sessions before depending on the setting.